`GET /v1/agents/{id}` in Claude Managed Agents retrieves an existing agent, and `.version` in its response is that agent's current latest version. The number is also available at write time: the responses of `agents.create()` and `agents.update()` each include `version`. Store it next to `agent_id` so that later sessions can be pinned to it, as in this Python SDK call, where `agent` is such a response:

```python
session = client.beta.sessions.create(
    agent={"type": "agent", "id": agent.id, "version": agent.version},
    environment_id=environment_id,
)
```